**Q: I'm new to the Miro plugin for Claude Code. I assumed `/miro-browse` is the skill for drawing and editing diagrams on a board. Is that correct?**

No, diagrams belong to a different skill. The Miro plugin connects Claude Code to your Miro boards and includes several custom skills, each with its own job. `/miro-browse` explores a Miro board and summarizes what is on it, which suits the moment when you want to know what a board contains. The skill for diagrams is `/miro-diagram`, which both creates diagrams and updates them. If you want an overview of a board, `/miro-browse` is the match, and if you want a diagram drawn or changed, it is `/miro-diagram`.